**How Cyera arrived at Claude Cowork: a sequence**

This account follows Joe Tustin, Cyera's Principal Technologist for Applied AI, and Steve Klementowski, its VP of AI.

1. **Claude Code in R&D.** When Tustin joined, the people using Claude Code internally were in R&D.

2. **A first move beyond engineering.** Tustin began bringing Claude Code to non-R&D staff and found that the challenge was education. Non-technical colleagues were scared to run commands in the terminal and to connect to Snowflake through an API.

3. **Demand builds.** Klementowski said Cyera wanted a general-purpose agentic tool so that people could solve their own workflows. Non-R&D staff had seen Claude Code and were asking for it, the technical teams were already heavy Claude users, and other tools offered little for business users. Expanding Claude to the whole company therefore made the most sense to him.

4. **A look at open source.** Tustin's first attempt turned up no shortage of code harnesses, but a UI not clearly built by engineers was hard to find. Someone who had never met a routine or a cron job would not know how to use such tools.

5. **The choice.** On seeing Cowork, Tustin told himself, "Okay, this meets us exactly where we are."

6. **The rollout.** Klementowski credited employee enablement and executive buy-in. Cyera held about 20 department-specific sessions and twice-weekly office hours, kept someone from AI engineering and data on call 24/7, and ran a day-long livestream of Cowork's capabilities. He also spoke at all-hands meetings about why the rollout was happening and when.